`client.get`, `client.post`, `client.put`, `client.patch` and `client.delete` are the low-level request methods of the `anthropic` Python SDK. Under 1.x, all five treat the value of `body=` as something to serialise to JSON, with no exception for raw `bytes`. That breaks 0.x code that passed bytes there. A payload that has to go out unchanged is passed as `content=`, which also takes an iterator when an upload is to be streamed.